**Q:** First multiagent project here. My coordinator in Claude Managed Agents delegates to several subagents, and some of their tools need my sign-off. Where will those requests turn up, and how do I know who is asking?

**A:** They arrive on the session stream you already read. Each subagent runs in its own thread, but in Managed Agents (beta), a request that needs your client is cross-posted to the primary thread. That covers a tool call paused for approval, whether under `always_ask` or under `auto` with no determination, and a call waiting for a custom tool result. The event's `session_thread_id` identifies the originating thread.

Calls the server denies under `auto` are different. They are not cross-posted, appear only on the subagent's own thread stream, and the subagent keeps running.